**Matching a proxy situation to its setup step**

A proxy that demands a username and password calls for a local forwarding proxy on the device. One that inspects TLS traffic calls for devices to trust the proxy's certificate. Wanting a different proxy from the one the OS settings name calls for pinning it through managed configuration (version 1.44121.1 onward). These are the three cases in which Claude Desktop on 3P needs proxy setup. In most other environments it runs behind a corporate HTTP proxy with nothing added.